**A broken External Storage bucket can still read as passing in Terraform**

An External Storage bucket, the bucket in an organization's own cloud account where Anthropic writes inference data, can stop working while Terraform continues to show `true` for its check result. The value reflects whether the latest recorded check was passed, and Anthropic says not to use it for monitoring. That value is the Boolean `healthy`, found under `status.active`, `status.available` and `status.draining` in the `anthropic_beta_external_storage` data source of the Anthropic Terraform provider.